Claude's Microsoft 365 connector can be restricted or removed after it is connected. A user can block individual tools, such as email search, or disconnect the connector altogether. For a personal Microsoft account, disconnecting does not finish the job: the permission given to Claude stays active in the Microsoft account until the user removes it at account.microsoft.com/privacy/app-access.